A handoff note for a school-bus route explainer reads, "keyless Claude access is configured; fill in the IDs." The engineer inheriting it needs to know which IDs, especially since the rule was enabled for both a pilot workspace and a production workspace.

Each Workload Identity Federation token-exchange request, which trades the identity provider's JWT for an Anthropic access token, carries:

- the federation rule ID (`fdrl_...`)
- the service account ID (`svac_...`)
- the organization ID
- the workspace ID, when the rule covers more than one workspace

The first two come from resources the **Connect workload** wizard creates in the Claude Console. Because this rule spans two workspaces, the request must set `workspace_id` to one of them, or the exchange fails. It also fails if the service account isn't a member of the chosen workspace.